**Q: I'm an Owner on our Claude Team plan. How do I let members move files to and from connected apps?**

File transfers with connectors are in beta, and on Team and Enterprise plans both sending and saving are off by default. Owners and Primary Owners can enable them:

1. Go to Organization settings > Connectors.
2. Under File transfers, turn on **File uploads to connectors**, **File downloads from connectors**, or both.
3. Ask users to start a new chat or Claude Code session.

Each setting applies to the whole organization, and connector tools you've blocked stay blocked. For chats, members also need **Chat and Cowork unified**, found in Organization settings > Capabilities.